**Q: I was browsing Anthropic's oncall-kit repo on GitHub and found an incident thread about crash-looping GPU agents. Is that a real outage at Anthropic?**

No, it is invented. The anthropics/oncall-kit repository, a reference implementation for putting Claude in a team's incident channel, includes a test-fixture corpus of fictional incident threads. The one you found, `test-fixtures/corpus/threads/INC-2027.md`, has "FICTIONAL — test fixture" in its heading.

It is written as a chat thread dated 2026-06-18. First, `alerts-bot` reports `runner-capacity` firing on gpu-pool. An engineer named Priya Shah then diagnoses a mismatch ("driver 535 vs toolkit expecting 550"), pins the driver version in the pool config, and marks the incident resolved at +63m.